An organization with a zero data retention (ZDR) arrangement can enforce JSON Schema on Claude's tool inputs, subject to qualifications. The one item cached is the JSON schema, kept no longer than 24 hours after its latest use, while neither prompts nor Claude's outputs are stored. Covered Models are subject to restrictions. These are the ZDR terms for strict tool use, enabled in the Claude API with `strict: true` on a tool.